Self-hosted runner recovery in Claude Code improved in version 2.1.317 in three related ways. After a 5xx server error other than 501 or 529, a runner's next poll opens a new connection instead of reusing the one that failed. Runner sessions follow the same rule, opening new connections after a 5xx other than 501 or 529. When a heartbeat gets no answer, a session opens new connections rather than trying each idle one in turn.